`Cross-matter context:` is a flag in the practice-level CLAUDE.md, the practice profile of Anthropic's ai-governance-legal plugin in the claude-for-legal repository. Its default value is `off`. According to the plugin's matter-workspace skill, while the flag is `off` a skill working in matter A "never reads" files in `matters/B/` for any other matter B. The skill calls this "the confidentiality guarantee the setting exists to provide."